A user who wants to draft a new email campaign, rewrite one that already exists or copy a past send can turn to a dedicated part of the ActiveCampaign plugin for Claude. Planning email content and choosing audiences fall under it as well. That part, which handles the planning, generation, editing and troubleshooting of email campaigns, is called `campaign-strategist`.